**`remote` overrides every other reach value**

`remote` is the value that the Claude Enterprise Plugins API assigns to `reach` when a plugin version declares an MCP server, a CLI, or something that counts as one. The rest of the version's declarations do not alter it: hooks, monitors or app settings alongside an MCP server still leave the version `remote`. An unreadable file does not alter it either. If the version declares an MCP server or a CLI, it is `remote` even when a skill's `SKILL.md` or a command file could not be read.